**Should I reorder my prompt template for screenshots?**

*My template puts the user's question at the top and appends their screenshot below it. I'm calling claude-opus-5-6. Is that wrong?*

It isn't wrong, but the reverse order is preferred. Anthropic's vision guidance, which covers claude-opus-5-6 and the other models with image support, is that Claude works best when images precede text. If your template can change, build the Python `content` list this way, with `screenshot_b64` holding the base64 string:

```python
content = [
    {
        "type": "image",
        "source": {"type": "base64", "media_type": "image/png", "data": screenshot_b64},
    },
    {"type": "text", "text": "What does this error dialog say?"},
]
```

The advice parallels placing long documents ahead of the query in text prompts. Should your use case need the question first, keep it: images after text, or between pieces of text, still perform well.